**Turning on EFS with the Admin API**

*I'm scripting EFS setup for an existing workspace. My plan is one call to attach the bucket and a second to disable Human Review, with separate buckets for the two storage fields. Any problems?*

Both parts need to change. With the Admin API, turn on Enterprise Frontier Safeguards (EFS) in one request that attaches the bucket and turns off Anthropic Human Review. Anthropic can refuse a bucket attachment while Human Review is on.

That request must also name the same bucket in both storage fields, `safeguards_storage` and `transcripts_storage`. The spelling differs in some SDK languages:

| Language | Field names |
| --- | --- |
| Java, PHP | `safeguardsStorage`, `transcriptsStorage` |
| C#, Go | `SafeguardsStorage`, `TranscriptsStorage` |